**`api_key` and `oauth_token` on a Claude apps gateway Anthropic upstream**

`api_key` and `oauth_token` are two credential forms for a `provider: anthropic` upstream in the Claude apps gateway, and they differ in the header sent. `api_key` sends `x-api-key`. `oauth_token` sends `Authorization: Bearer` and fits organizations that issue short-lived tokens instead of long-lived API keys. The gateway reads the bearer once at startup, so refresh it by remounting the secret and restarting.

```yaml
upstreams:
  - provider: anthropic
    auth:
      oauth_token: ${file:/var/run/secrets/anthropic-oauth-token}
```